**I'm nervous about an assistant emailing discounts to lapsed customers without asking me. How does the review-reputation example handle win-back messages?**

It asks the owner before writing anything. In the example for the review-reputation skill in Anthropic's small-business plugin, the owner of Okonkwo Mechanical sees this question ahead of any outreach to quiet customers:

```
What's on the table for a win-back?

  Something like a discount or a free check-up
  A straight personal note with no offer
  A call from you
```

Ray Okonkwo picks a call for Dana R. and a note for M. Alvarez and Bellhaven Apts, and he authorizes a free fall check-up for Bellhaven. In the example, nothing is drafted until he says so, and nothing sends until he approves each message.